A pull request with a new DataHub connector has landed in Hana's review queue. As a maintainer, she worries about more than style: an error could be swallowed without anyone noticing, tests could be thin, and she has to decide whether the change is safe to merge.

For this job the DataHub Skills plugin, listed in the Claude marketplace, includes the `datahub-connector-pr-review` skill. It reviews DataHub connector implementations against 22 golden standards, the plugin's name for its connector standards. The review covers six areas: compliance, code quality, silent failures, test coverage, type design and merge readiness. The skill is meant for use when reviewing connector code, which is Hana's situation. Her worry about swallowed errors falls under silent failures, her doubt about tests under test coverage, and her final decision under merge readiness.